**Q: Init settings for the Zoom Video SDK on Windows: what goes in?**

The Zoom plugin's "SDK Architecture Pattern" guide, in the GitHub repository anthropics/knowledge-work-plugins, fills a `ZoomVideoSDKInitParams` with two values and passes it to `sdk->initialize(initParams)`. It sets `domain` to `L"https://zoom.us"` and `videoRawDataMemoryMode` to `ZoomVideoSDKRawDataMemoryModeHeap`.

```cpp
ZoomVideoSDKInitParams initParams;
initParams.domain = L"https://zoom.us";
initParams.videoRawDataMemoryMode = ZoomVideoSDKRawDataMemoryModeHeap;
sdk->initialize(initParams);
```

The `sdk` pointer is the root singleton from `CreateZoomVideoSDKObj()`. In the guide's sequence, initialization comes after the event delegate is registered with `sdk->addListener(new MyDelegate())` and before the app calls `sdk->joinSession(context)` to enter a session.